**Comparison: Safety Assessment Committee and Independent Safety Monitor**

The NIH/FDA Phase 2 and 3 protocol template that ships with the clinical-trial-protocol skill in Anthropic's anthropics/healthcare repository describes several forms of safety oversight. Two of them are the safety assessment committee and the Independent Safety Monitor (ISM). The template defines the ISM in its own words. For the committee it quotes page 4 of the FDA Draft Guidance for Industry "Safety Assessment for IND Safety Reporting," where IND means Investigational New Drug Application.

| | Safety assessment committee | Independent Safety Monitor |
|---|---|---|
| Who | A group of individuals chosen by the sponsor | A physician, nurse or other individual with relevant expertise |
| Purpose | Reviewing safety information for IND safety reporting purposes | Providing independent safety monitoring in a timely fashion |
| What is examined | A development program, across trials, INDs and other sources | Adverse events, plus individual and cumulative participant data |
| Bearing on the study | Can take part in decisions on whether study conduct should be revised | Makes recommendations on the safe continuation of the study |

Timing is central to the template's account of the ISM. Adverse events are reviewed immediately after they occur or are reported, and the monitor follows them up until they resolve.

The committee's influence on study conduct is described by the draft guidance as something it can do, possibly together with other parties. Steering committees and data monitoring committees (DMCs) are the partners named as examples. The revisions given as examples are a change in eligibility criteria and a revision of informed consent.